Artists at an animation studio keep asking a chat bot which revision of the storyboard-notes instructions is newest. The bot answers from a spreadsheet that someone updates by hand, and the sheet often lags behind.

Those instructions are a custom Agent Skill, an uploaded folder that extends Claude, and Claude Platform returns its details on request. Given the Skill's ID, the Python SDK's retrieve call fetches that single Skill:

```python
client = anthropic.Anthropic()

skill = client.skills.retrieve(skill_id="skill_01AbCdEfGhIjKlMnOpQrStUv")

print(f"Skill: {skill.display_name}")
print(f"Latest version: {skill.latest_version_id}")
print(f"Created: {skill.created_at}")
```

The ID of the newest version is in `skill.latest_version_id`, the creation time is in `skill.created_at`, and the readable label is in `skill.display_name`. The bot can build its reply from those three fields and drop the spreadsheet.